Edits to a Claude Managed Agents agent are published as new versions when the Anthropic Terraform provider applies them. Consider an agent created on Monday and modified by an apply on Tuesday: Monday's definition is number 1, and Tuesday's apply gives the agent a higher number. A further apply that alters the agent pushes it higher again. That count is held in the `version` attribute of the `anthropic_beta_agent` resource, a type that calls a beta API.